# Reading the Claude Code Review check run

Code Review, the Claude Code feature that reviews pull requests, reports its progress through a check run named **Claude Code Review**. The title of that check run tells you how far the review got, which makes it the first thing to read when a review seems missing or incomplete.

Two titles describe a review that is still under way. **Code review queued...** means the review is waiting to start, and **Code review in progress...** means it is running. Neither calls for any action other than waiting until the title changes.

**Code review found no issues** describes a review that ran to the end and posted no findings. On a pull request that was reviewed before, open the review body as well, because it may carry a count of findings that this review omitted.

**Code review skipped — no new changes** appears after a push when Code Review kept the result of an earlier review. A developer who wants a review regardless can comment `@claude review` on the pull request.

Three more titles report that no complete review exists, and they differ in how far things went. **Code review failed** and **Code review timed out** both mean that the review didn't finish, so it may need to be run again. **Code review declined** means that the review never ran. For a declined review, the explanation to look for is in the check run's summary: if the summary names a budget or a spend limit, treat the problem as a budget one, and look on the pull request for Claude's comment about the skipped review.